An IT administrator at a large logistics firm saw in August 2026 that a coding assistant would begin acting with fewer approval prompts, and she needed to know whether her staff were affected yet. They were not, if the firm used Claude Enterprise. As of Anthropic's August 7, 2026 announcement, Claude Code auto mode remained opt-in for Enterprise users and for users who access Claude Code via the Claude API, giving admins time to review the change. Auto mode sends each tool call through a classifier in place of prompting the user. Anthropic said it planned to make auto mode the default for these users in the coming month and would notify Enterprise admins before doing so. In the meantime, Enterprise admins could make it the default themselves through managed settings.